**Q: Running Claude Code on an EC2 box that has an instance profile. Still need to configure AWS credentials for Bedrock?**

No, you can skip that step. Claude Code on Amazon Bedrock gets credentials from the default AWS SDK credential chain, and an Amazon EC2 instance profile already supplies credentials to that chain. Amazon ECS task credentials work the same way, as does any other case where the machine already feeds the chain.

Only the credential configuration step of the manual setup drops out. The use case form still has to be submitted once per AWS account before an Anthropic model is first invoked, and you still need appropriate IAM permissions.